**How the Claude API skill's `hillclimb` search works**

The Claude API skill includes a command named `hillclimb`, which automates the search for a better configuration of a workload. The things it varies are the effort level, the model and the prompt, and it measures every candidate against an evaluation set. Nothing is spent at first: the command asks four questions, lays out a plan, and waits for approval.

Once approved, the search proceeds in rounds. A round consists of one proposed change and a run of the full evaluation set. Two conditions must both hold for the change to stay. The number must have moved, and the mechanism predicted for the change must be visible in the usage data. After three consecutive rounds that bring nothing, the search stops and reruns the winner on fresh runs to confirm it.

Anthropic ran two such searches on the retail domain of tau2-bench, a benchmark for conversational agents. Its 114 tasks were divided in half, with 57 for the search and 57 held out, which the search never read. Starting points and the confirmed configuration were scored as the mean of three held-out runs. Steps that were kept were judged on two runs.

The mechanism check is easiest to see in the first step of the first search, which moved Claude Opus 5 from its default effort to `low`. Cost per task dropped from $0.142 USD to $0.119 USD, or 17%. The usage data showed why, with output tokens down 34% while the number of calls stayed flat. The pass rate was 76.0% at the start and 77.8% on a three-run confirm after the search.